**Can I read a response field that the Python SDK's types don't list?**

*I suspect the Claude API is returning a property that my editor's auto-complete doesn't know about. Do I have to drop down to raw JSON to get at it?*

No. Responses in the Anthropic Python SDK are Pydantic models, and undocumented properties are available on them as extra fields. If you know the name, read it as an ordinary attribute. To see everything undocumented at once, use `model_extra`, which gives you all the extra fields as a dict:

```python
from anthropic import Anthropic

client = Anthropic()
response = client.messages.create(
    model="claude-opus-5-6",
    max_tokens=1024,
    messages=[{"role": "user", "content": "Hello"}],
)

print(response.model_extra)  # dict of all extra fields
# A single one: response.unknown_prop
```

Here `unknown_prop` is a placeholder for whatever the undocumented property is actually called.